# Troubleshooting: `prefix_diff.py` prints `CHAIN-BREAK`

**Context.** `prefix_diff.py` is the Python script that compares consecutive captured Claude API requests to find changes to content already sent. It serves applications on models with preserved thinking, such as Claude Fable 5.2 and Sonnet 5.5+, where replayed `thinking` blocks are checked against the conversation that produced them.

**Symptom.** The output contains a `!` chain line, printed as `CHAIN-BREAK`, and the script's exit status counts it.

**Severity.** Treat the line as a break. It is not a warning: it means that turns already sent came back with their thinking blocks changed in a way the API rejects.

**Cause 1: a gap or reorder in the thinking blocks.** Whatever blocks the harness keeps must be a contiguous window of the original sequence. Suppose a conversation produced four blocks, labelled A, B, C and D:

| Blocks replayed | What changed | Outcome |
|---|---|---|
| C, D | dropped from the front | fine |
| A, B | dropped from the back | fine |
| B, C | dropped from both ends | fine |
| A, C, D | B removed from the middle | C, the block after the gap, fails |

Reordering blocks fails as well.

**Cause 2: summarized messages left in place.** The line also fires when messages that were summarized have not been removed from the request.

**Why the content diff is a separate signal.** The script's content comparison skips the thinking blocks themselves, mirroring what the API ignores, together with smaller cases listed in the script's header, such as one turn split into several messages or a tool field left at its default. Read the chain line alongside the `MATCH` or `MISMATCH` verdict, since it matters just as much.